"When does it start, and what does it cover?" A company that Anthropic approved for zero data retention (ZDR) through a platform's Claude API product could ask both. It starts after the platform moves the company's traffic to the workspace with ZDR, a fact the platform is expected to communicate. It covers the company's internal use only, so if this end customer (the platform's customer) also serves Claude to customers of its own, those requests remain in the 30-day retention workspace.